**Tool Reference: RingCentral Phone on the Claude Marketplace**

The Claude marketplace listing for RingCentral Phone, a plugin for managing personal RingCentral communications from Claude, names 24 tools. They can be sorted by name into the groups below.

| Group | Count | Tools |
|---|---|---|
| "About" tool | 1 | `about_ringcentral_mcp_tools` |
| Names starting with `get_my` | 7 | `get_my_call_activity`, `get_my_call_insight`, `get_my_call_recording_metadata`, `get_my_communication_inbox`, `get_my_message_detail`, `get_my_phone`, `get_my_sms_thread` |
| Call logs, recordings and message records | 5 | `list_user_call_log`, `list_message_store_records`, `platform_read_user_call_record`, `platform_read_call_recording`, `platform_read_call_recording_content` |
| Contacts and directory | 5 | `platform_list_contacts`, `platform_list_favorite_contacts`, `platform_read_contact`, `platform_list_directory_entries`, `platform_read_directory_entry` |
| Account info, sites, answering rules and phone numbers | 5 | `platform_get_account_info_v2`, `platform_read_account_info`, `platform_list_administered_sites`, `platform_list_answering_rules`, `platform_list_extension_phone_numbers` |
| SMS creation | 1 | `message_store_create_smsmessage` |

Several names are easy to confuse. Three tools mention call recordings: `get_my_call_recording_metadata` belongs to the `get_my` family, while `platform_read_call_recording` and `platform_read_call_recording_content` carry the `platform` prefix. Two tools refer to account info, and only `platform_get_account_info_v2` has a version suffix; the other is `platform_read_account_info`.

Within the contact and directory group, list and read names come in pairs. `platform_list_contacts` sits alongside `platform_read_contact`, and `platform_list_directory_entries` alongside `platform_read_directory_entry`. Favorites have a list tool of their own, `platform_list_favorite_contacts`.

Thirteen of the 24 names begin with `platform`, seven with `get_my`, and two with `list`, namely `list_user_call_log` and `list_message_store_records`. The remaining two are `about_ringcentral_mcp_tools` and `message_store_create_smsmessage`.